**`is_interrupt` in `PostToolUseFailure` input**

`is_interrupt` is an optional boolean in the JSON that Claude Code sends to `PostToolUseFailure` hooks, which run when an executing tool fails. It is true when the failure reached Claude Code as an abort and not as an error reported by the tool. The field does not signal a cancelled tool: cancelling a running tool doesn't fire this hook at all, and the interruption message appears in the tool result instead.